**Postmortem: a cost search that kept going after it had its answer**

*Background (hypothetical).* A team moved its document-summarization app from an older Claude model and prompt to a current one, and used its eval to look for a cheaper configuration at equal or better quality. The search overran its schedule for three reasons.

*Finding 1: seven prompt rounds on one model.* The only real savings from prompt editing arrived in the first and second rounds. That matches the pattern measured on representative benchmark evals, where wins come in rounds 1-2. Prompt work should have been capped at about 3-4 rounds, a limit that is counted separately for each model.

*Finding 2: extra probes for reassurance.* The model×effort walk compares cells, each cell being one Claude model paired with one effort setting. It had settled on an incumbent, the best cell so far, when the team ran two more cells "to be sure". Those probes should have been skipped. Information from outside the walk has one sanctioned purchase route, the declared quality-reference cell.

*Finding 3: a failed confirm reused as search data.* The joint confirm, the final gated check of the combined configuration, did not pass its gates. The team then read through the confirm results, picked a new variant from them, and began another round. A confirm has two outcomes. A pass means the configuration ships. A failure means the team reports, honestly, the best configuration that did pass its gates, and does not search again on the confirm data.

*Actions.* Record the per-model prompt cap and the quality-reference cell in the search plan. State in the plan that a failed joint confirm leads to a report of the best gated configuration.